A cloud identity for Claude Code's self-hosted Agent Proxy is an AWS or Google Cloud identity that belongs to the proxy and is used from entries in its secrets file, the file that lists the proxy's credential entries and their hosts. By default, sessions can make the calls that this identity has permission for on the hosts the entry lists, and that includes writes and secret reads. Apply the AWS or Google Cloud permission limits before you add the entry.